**Managing MCP servers and output styles from inside VS Code**

Two tasks became possible within the Claude Code VS Code extension on September 4, 2026, with version 2.1.261. To create a custom output style, a guided flow writes the style file and shows it in the list immediately; it sits in the Output styles menu as "Build a custom style". To add or delete an MCP (Model Context Protocol) server while staying in the IDE, open the MCP servers dialog and use its Add server form or Remove action.